**Where to find a list of Zoom Meetings endpoints in the Zoom plugin**

A developer who needs the HTTP methods and paths for Zoom's Meetings product area can find them collected in one inventory within the anthropics/knowledge-work-plugins repository on GitHub. The entries were generated from the `paths` object of the official Zoom API Hub OpenAPI document, so the list is a mirror of what Zoom publishes there. This inventory, which describes itself as authoritative for Meetings, belongs to the partner-built Zoom plugin for Claude and sits at `partner-built/zoom-plugin/skills/rest-api/references/meetings.md`.